**The exit code 137 message from the Claude Code install script**

`Installation was killed before it could finish (exit code 137)` is what the Claude Code install script prints on Linux after an out-of-memory kill, meaning that the kernel ended the install step for lack of free memory. The message also states how much memory the install needs, which is roughly 512MB free, and asks you to free memory and run the script again. The full text reads:

```text
Installation was killed before it could finish (exit code 137). This usually means the system ran out of memory.
Claude Code needs roughly 512MB of free memory to install. Free up memory, then run this script again.
```